Can a setup role call AWS KMS directly to decrypt with your bucket's key? Not in customer-owned Amazon S3 storage for Enterprise Frontier Safeguards, which is in beta. Encryption and decryption with the key work only by way of Amazon S3, and no role's KMS permission extends beyond the one key that the setup file creates for the bucket. The restriction to S3 comes from the `kms:ViaService` condition, set for Amazon S3 in the bucket's region on `kms:GenerateDataKey` and `kms:Decrypt`.